Hand-built HTTP requests fill a Python module at a genealogy research site. The module pulls the company's Claude consumption and spending from `GET /v1/organizations/usage_report/messages` and `GET /v1/organizations/cost_report`, and its maintainer wants ordinary SDK method calls instead.

Those two Admin API reports are legacy. They remain supported, but the SDKs do not include them. The SDK route to usage and cost figures is the beta Usage and Cost Analytics API, which has two accessors in the Python SDK, each with a `list` method:

| Question | Python method | REST path |
| --- | --- | --- |
| Usage | `client.beta.organization.analytics.usage.list` | `/v1/organizations/analytics/usage` |
| Cost | `client.beta.organization.analytics.cost.list` | `/v1/organizations/analytics/cost` |

The Admin API, which manages the organization itself, is in SDK releases from August 26, 2026 on. The Claude Enterprise Analytics API shares the `.analytics` accessor but is a separate API. Usage and Cost Analytics works for both Console and Claude Enterprise organizations.